The Electron API Reference is a file in the Meeting SDK skill of the partner-built Zoom plugin, a Claude plugin for planning, building, and debugging Zoom integrations, kept in Anthropic's knowledge-work-plugins GitHub repository. Its path is `partner-built/zoom-plugin/skills/meeting-sdk/electron/references/electron-reference.md`. According to the file, its reference set includes module docs for five areas: auth and SDK bootstrap, meeting service and feature controllers, settings controllers, raw data and advanced modules, and generated JS wrapper documentation.